`session.thread_status_idle` and `session.thread_status_terminated` report the state of an advisor thread in Claude Managed Agents (beta); they say nothing about whether the advice has been delivered. The advisor thread, named `anthropic.advisor`, is spawned when the primary thread consults the advisor model. Its advice travels in an `agent.thread_message_received` event, and that event may come after either status event. A client should not read idle or terminated as "advice already delivered."